Once the ZIP for the lab data conversion skill has been unzipped so that its `SKILL.md` sits at `~/.claude/skills/instrument-data-to-allotrope/SKILL.md`, the remaining step is to verify that Claude Code lists it. Launch Claude Code and check that the name `instrument-data-to-allotrope` shows up. The command that performs this check is:

```
/skills
```